When Claude takes over a data read from a subagent in the estate-and-tax-brief skill, the inline read is meant to obey the same system-specific instructions the dispatched one would have. The skill, which ships in the Claude for Financial Advisors plugin from Anthropic, sets a check ahead of the first call: look for a folder carrying that system's name and, where one exists, read all of its files and follow them from start to finish of the read. The place to list for that folder is `${CLAUDE_PLUGIN_ROOT}/providers/`.